An engineering lead at a freight-scheduling company is filling in a vendor inventory. For each service the product relies on, she has to record its release stage and which terms govern it. One row is for the route her team is using to encrypt its Claude data with its own key.

That route is Enterprise Frontier Safeguards (EFS), one of the ways an organization gets access to customer-managed keys on Claude Platform. For the release stage, she writes beta, because EFS is in beta. For the terms, EFS is available under the organization's agreement with Anthropic. Examples of that agreement are the Internal use only terms, the Commercial Terms of Service (https://www.anthropic.com/legal/commercial-terms), and the Service Specific Terms (https://www.anthropic.com/legal/service-specific-terms).